`event_deltas` is the parameter for token-preview streaming in Claude Managed Agents. It is part of the 2026-07-01 Managed Agents update and rolls out per organization. When an organization does not have access, the parameter is silently ignored: no `event_start` arrives, and replies land whole instead of streaming in. The setup guide for the assistant-ui quickstart says this is not a bug, and the quickstart handles both cases with the same code path. It recommends confirming which behavior is present before trying to "fix" streaming.